A freelance developer has nearly finished preparing a new notebook for the anthropics/claude-cookbooks repository on GitHub. One box on the pull request form is still empty, the one about listing her notebook in a file she has never touched, and she wants to know how to do it.

The file is `registry.yaml`. Adding an entry to it is the last item on the Cookbook Checklist, the part of the repository's pull request template meant for new cookbooks or significant updates to existing ones. The template gives two ways to add the entry. The first is to run this command, replacing the placeholder with the path to her notebook:

```
/add-registry <notebook-path>
```

The second is to add the entry to `registry.yaml` manually. Either route satisfies the checklist item, and once the entry is in place she can change that box from `[ ]` to `[x]`.